**We have loads of engineers and I'm clearly not getting all of them back. What's the loop for fetching every record for a day from the Claude Code Analytics API?**

The Claude Code Analytics API handles large organizations with cursor-based pagination, where each response gives you a token for the next batch. Send a first request with `starting_at` and, optionally, `limit`. Check `has_more` in the response. When it is `true`, copy the `next_page` value into the `page` parameter and call again:

```bash
curl "https://api.anthropic.com/v1/organizations/usage_report/claude_code?\
starting_at=2025-09-08&\
page=page_MjAyNS0wNS0xNFQwMDowMDowMFo=" \
  -H "anthropic-version: 2026-10-21" \
  -H "x-api-key: $ANTHROPIC_ADMIN_KEY"
```

The token shown is an example; use the one from your own response. Keep going, taking the newest `next_page` each time, and stop once `has_more` comes back `false`.